Once a Playwright test has been identified as failing, flaky, or slow, an agent has two ways to deal with it: repair the test, or quarantine it by setting it aside from the other tests. An agent can also check user flows by using a remote browser. These abilities are described in the Claude marketplace listing for the Endform plugin, which works with Endform, a service that runs existing Playwright suites in parallel.